**Q: Does the MCP Inspector's terminal UI have something like the web client's Connection Info panel?**

Yes, the **Auth** tab. In the MCP Inspector TUI (the terminal user interface), press `a` to open it. It shows the same OAuth fields as the web client's Connection Info panel: the authorization status, the client registration type, the client ID, the granted scopes, and the access token. It adds the access token's decoded, unverified claims.

The **Auth** tab also clears OAuth state the same way the web client does. Clearing there revokes the grant at the authorization server too, unless the server's **Revoke tokens on clear** setting is off.